**RAINN's contact channels: established, added and planned**

RAINN, the Rape, Abuse & Incest National Network, has widened the ways survivors of sexual violence can reach it. The status of each channel below follows what CTO William Bondurant and Anthropic described in a Q&A about RAINN's use of Claude Code.

- **Established:** the traditional phone, online and text hotline.
- **Added:** Signal and WhatsApp, encrypted messaging platforms on which survivors don't have to give RAINN any information about who they are.
- **Deployed for a partner:** a full WhatsApp, text and phone service for a university that was expanding its services for students affected by sexual violence. The university's timing shifted, and it wasn't sure when it would be ready. Once it said go, RAINN's principal engineers tasked Claude Code with building the connectors, and the service was live within a week. Bondurant said Claude Code let RAINN follow the university's schedule at a velocity he could not otherwise have delivered.
- **Planned:** Telegram, which Bondurant described at the time as coming soon.

One test applies to any channel that RAINN brings online. Bondurant said it must be anonymous, confidential and encrypted, because reaching out can carry a real fear of repercussions and the survivor has to be able to trust the channel completely. He also said that the platform has to earn that trust itself, beyond RAINN's own promise to the survivor. In his view, Signal, WhatsApp and Telegram qualify because nobody can see the messages, neither employees nor bad actors.